# Decision guide: checking extension support before choosing an MCP gateway

**Which part of the MCP Extension Support Matrix applies?** If you need something that manages or routes connections between Model Context Protocol (MCP) clients and MCP servers, look under "Platforms and gateways". A library for building your own client or agent belongs under "Frameworks and SDKs" instead, and a tool for building, testing or debugging servers belongs under "Developer tools".

**What are the candidates?** The platforms and gateways group names ToolHive, Kody, Archestra.AI and agentgateway. The matrix is maintained by the community and shows support for official MCP extensions.

**Do you need an auth extension?** There are two. OAuth Client Credentials provides machine-to-machine auth without an interactive user login, and Enterprise-Managed Authorization provides centralized access control through an enterprise identity provider (IdP). Support for them is tracked apart from the core MCP authorization features, so knowing that a gateway handles core authorization does not answer this question. For the latest implementation status, consult each extension's specification and the `ext-auth` repository at github.com/modelcontextprotocol/ext-auth.

**Do you need Events?** The Events extension delivers upstream events by poll, push or webhook. Look at which modes a row names, since named modes are the only ones that client supports and a check means all three. Then account for age: the majority of the listed Events implementations are older than the point at which SEP-3415 became Final, and they follow the draft specification.

**Is the other side ready?** Extensions are opt-in, and one takes effect only when client and server both declare support for it.